An `artifacts` entry describes a versioned document, for example code or Markdown, that the assistant generated or updated in its response. The array is typically found on assistant messages returned by Get chat messages in the Claude Compliance API (Claude Enterprise only), and it can be `null`. Code artifacts with the `cart_` ID prefix are not in it, and a report from Claude's Research feature can be missing. An entry has four fields:

```json
{
  "id": "claude_artifact_01HqRsTuVwXyZa2BcDeFgH4J",
  "version_id": "claude_artifact_version_01KmNpQrSt3UvWxYz5AbCdEfG",
  "title": "Dashboard Requirements Draft",
  "artifact_type": "text/markdown"
}
```